**Q:** How big a difference can prompt cleanup make to a cheap setting that scored badly? I'm skeptical that a low-effort Claude config goes from unusable to fine.

**A:** It has happened. In one measured migration, the mid-tier model at low effort scored 0.64 with the dated prompt and 0.98 after cleanup on the frozen model. The kind of cleanup matters: it was the third-round, transcript-driven kind. Whether the lighter mechanical prompt audit, done before the model and effort comparison, recovers such a setting alone is untested. An earlier program suggests it closes much of the gap, since audited configurations scored far above swap-only ones on the same eval, but that evidence is suggestive only. Re-measure on your eval.